Whole numbers and decimals get different JSON Schema types, and in the Claude PHP SDK the declared property type decides which one a structured outputs schema uses. An `"integer"` field comes from a property typed `int`, while a `"number"` field comes from `float`. For a true-or-false `"boolean"`, declare `bool`, and for text under `"string"`, declare `string`. The SDK infers each of these from the native PHP 8 type on the model class.

```php
use Anthropic\Lib\Concerns\StructuredOutputModelTrait;
use Anthropic\Lib\Contracts\StructuredOutputModel;

class Recipe implements StructuredOutputModel
{
    use StructuredOutputModelTrait;

    public int $servings;
    public float $flourKg;
    public bool $vegetarian;
    public string $title;
}
```